**Removed, deprecated, restored: a comparison from Claude Code 2.1.72 to 2.1.75**

Claude Code retired three things in this range of versions and brought one back. The table sets them side by side.

| Item | Version | What happened | What followed |
|---|---|---|---|
| Max effort level | 2.1.72 | Removed | Low, medium and high remained |
| `model` parameter on the Agent tool | 2.1.72 | Restored | Per-invocation model overrides |
| `/output-style` command | 2.1.73 | Deprecated | Use `/config` |
| Old Windows managed settings fallback | 2.1.75 | Removed | Use the `Program Files` path |

The Windows removal was labeled a breaking change. The fallback at `C:\ProgramData\ClaudeCode\managed-settings.json` had already been deprecated, and 2.1.75 took it out. The location to use is `C:\Program Files\ClaudeCode\managed-settings.json`.

The `/output-style` entry was a deprecation with a change in behavior attached. Along with directing users to `/config`, version 2.1.73 made the output style fixed at session start to improve prompt caching.

Dropping max was part of a wider simplification of effort in 2.1.72. The levels took on the symbols ○ ◐ ●, the persistent icon gave way to a brief notification, and `/effort auto` served to reset to the default. One version later, in 2.1.73, `/effort` became usable while Claude is responding, in line with `/model`.

The restored `model` parameter was not the only tool change in 2.1.72. That release also added `ExitWorktree`, a tool for leaving a session entered with `EnterWorktree`.